The `Verified` column appears in the Excel output of `tabular-review`, a skill in the corporate-legal plugin of Anthropic's claude-for-legal repository. The skill lists it among its output safeguards as the one that makes the verification state auditable. There is one such column per data column, it is blank by default, and the reviewer marks it.